A command-line script that shows Claude's answer as it arrives needs the text alone, without inspecting event types. The Anthropic Ruby SDK covers this with a streaming helper, `stream.text`, used on the result of `anthropic.messages.stream`. Accumulation and SDK-specific events are among the other helpers that this method exposes.

```ruby
anthropic = Anthropic::Client.new
stream = anthropic.messages.stream(
  max_tokens: 1024,
  messages: [{role: :user, content: "Tell me a short story."}],
  model: Anthropic::Model::CLAUDE_OPUS_5_6
)

stream.text.each { |text| print(text) }
```